An IT consultant serves three clients. One stores signed agreements in iManage, another in a Google Drive folder, and the third in Conga. All want renewal alerts from the Renewal Watcher template in anthropics/claude-for-legal, which defaults to Ironclad through `IRONCLAD_MCP_URL`.

Each client needs a different change. For iManage, she sets `IMANAGE_MCP_URL` and flips the `imanage` connector on in both `agent.yaml` and `subagents/repo-reader.yaml`:

```yaml
default_config: { enabled: true }
```

The Google Drive client relies on the `gdrive` connector and the fallback search path of `repo-reader`, the worker that reads contracts. Conga takes more work. The README names it, along with Agiloft, as a CLM (contract management system) without a public MCP, so she wires a custom connector and updates the MCP server block.